Before staff at a regional travel agency add any outside tool to Claude, the office's IT administrator, Hannah, wants to know whether anyone has checked who is behind it. A colleague has asked for a plugin that manages website tags.

The plugin in question is Google Tag Manager by Markifact. Its page in the Claude marketplace has a field called Developer tier, and for this plugin the value is Verified. The page also explains the label: "Verified plugins come from developers whose identity Anthropic has verified." The developer here is Markifact, named in the listing's "Made by" line.

Hannah can therefore record that Anthropic has verified the identity of the developer of Google Tag Manager by Markifact. The wording of the label concerns the developer's identity, and the listing puts a "Learn more" pointer beside the explanation for further detail.